A mentor reviewing a junior colleague's bad afternoon finds six files edited together, an error skimmed, and nothing saved since morning. The Debugging Guide written for the coding agent in the archived `anthropics/riv2025-long-horizon-coding-agent-demo` repository names these habits in its list of five anti-patterns, each paired with a correction.

- **Making multiple changes at once:** change one thing, test, and repeat.
- **Ignoring error messages:** read the full stack trace.
- **Assuming without verifying:** always confirm with logs or tests.
- **Fixing symptoms not causes:** ask "why" until the root cause is found.
- **Skipping git commits:** commit working states before risky changes.

The colleague's afternoon shows the first, second and fifth. The guide's closing reminders back the last correction with "Git is your safety net - commit often", and they advise simplifying the problem when truly stuck.